Leila coordinates accounts payable and has a three-step procedure for filing expenses from receipts. Her staff are split across chat, Cowork, and Claude Code, and she currently keeps the steps in a note that each person pastes into Claude.

A skill inside a Claude plugin fits, because plugin skills load in all three apps. A skill is a `SKILL.md` file in its own folder under `skills/`, with `name` and `description` in its frontmatter. The folder name must match the `name` field, so this skill is saved as `skills/file-expense/SKILL.md`:

```markdown
---
name: file-expense
description: File an expense report. Use when the user mentions a receipt, reimbursement, or expense, or asks to submit spending for approval.
---

To file an expense:

1. Read the amount, date, merchant, and currency from the receipt.
2. Call the expenses connector's `create_report` tool with those fields.
3. Reply with the report number and its approval status.
```

The second step calls a tool from the plugin's `expenses` MCP connector.